A developer at a boutique investment bank is adding a new plugin to Anthropic's financial services repository. She needs to know where it gets listed, where its name and version go, and where to keep settings that are hers alone.

Four key files in anthropics/financial-services answer this. `marketplace.json` is the marketplace manifest, which registers all plugins with their source paths, so her plugin is listed there. `plugin.json` holds one plugin's metadata: name, description, version and component discovery settings. `mcp-categories.json` contains the canonical MCP category definitions shared across plugins, so categories are defined in one place rather than plugin by plugin. Files matching `*.local.md` hold user-specific configuration and are gitignored, which means that Git leaves her personal settings out of her commits.